**Translation exercise: from environment variables to a Kubernetes settings file**

An engineer deploying self-hosted Claude Managed Agents on Kubernetes drafts three environment variables for risk detection, the feature that checks agent sessions and flags risky ones:

```
CMA_RISK_DETECTION__SERVE=true
CMA_RISK_DETECTION__RETENTION_AGE=672h
CMA_CONSOLE__TIMEZONE=Asia/Tokyo
```

Kubernetes and Docker Compose deployments take these values in the server's settings file, not as variables, so the draft has to be rewritten.

*First, find the keys.* `CMA_RISK_DETECTION__SERVE` stands for `risk_detection.serve`, `CMA_RISK_DETECTION__RETENTION_AGE` for `risk_detection.retention_age`, and `CMA_CONSOLE__TIMEZONE` for `console.timezone`.

*Next, nest them.* Every dot opens one more level. On Kubernetes, the result sits under `config` inside the `server` block that you already have:

```yaml
server:
  config:
    risk_detection:
      serve: true
      retention_age: 672h
    console:
      timezone: Asia/Tokyo
```

Where a section such as `console` is already present, put the new key inside it. Apply the change after editing. Be deliberate about the `retention_age` line: it starts a deletion of reviews and past checks that can't be undone.

*Finally, ask whether `serve: true` is needed.* With `serve` left out, the server offers risk detection whenever it can run it. The value `false` switches the feature off. An explicit `true` makes the server refuse to start in three situations:

1. `retention_age` is shorter than `672h`.
2. A `mail` section exists with `mail.username` set but no password, or with a password but no `mail.username`.
3. The server is configured for several tenants.

The value `672h` passes the first test, because it isn't under the threshold. The engineer still has to look at the mail credentials and the tenant setup before keeping that line.